The `content` field of an `mcp_tool_result` block in the Claude beta Messages API takes one of two forms: a plain string, or an array that holds text blocks and image blocks. An image block in that array is an image from an MCP (Model Context Protocol) tool's result, sent back from an earlier response. It has `type: "image"`, a base64 `source` made of the image's media type and base64 data, and an optional `transformations` field that configures what the server applies to the image before the model observes it. The string form looks like this:

```json
{
  "type": "mcp_tool_result",
  "tool_use_id": "TOOL_USE_ID",
  "content": "Build finished"
}
```